**Q: I saved a settings change for the Claude Office add-in two minutes ago, and a colleague says nothing looks different in PowerPoint. I thought saves were instant. Did it fail?**

Changes aren't instant, so two minutes is too early to tell. A change made in the Enterprise Admin Console usually reaches a Claude for Microsoft 365 add-in within about 10 minutes, provided that the add-in is online. If your colleague still sees the old behavior after that time, ask them to restart the Office app, which is PowerPoint in this case. Also keep in mind that console settings apply only to members who signed in to your organization from the add-in.